Someone holding a research report, an internal analysis or an exported set of data may want its key content on slides without retyping and reformatting it by hand. Claude can draw the pertinent material out of such a document and lay it out as correctly formatted slides. In the Claude for PowerPoint add-in, the way to hand the document over is to upload it with the plus button.